A freelance DevOps contractor is handed a deployment of the long-horizon coding agent demo and told that the agent never saves which session or issue it is working on. He needs the exact permissions to add.

In the archived `anthropics/riv2025-long-horizon-coding-agent-demo` repository, the CDK-generated policies lack `ssm:PutParameter`, so the SSM parameters `/claude-code/session-id` and `/claude-code/current-issue` are never written and the issue-poller loses its signal for detecting stale sessions. `LEARNINGS.md` gives this inline policy as the fix:

```json
{
  "Version": "2012-10-17",
  "Statement": [{
    "Effect": "Allow",
    "Action": [
      "ssm:PutParameter",
      "ssm:GetParameter",
      "ssm:GetParameters",
      "ssm:DeleteParameter"
    ],
    "Resource": "arn:aws:ssm:<REGION>:<ACCOUNT_ID>:parameter/claude-code/*"
  }]
}
```

The four actions are scoped to parameters under `claude-code/`. `<REGION>` and `<ACCOUNT_ID>` stand for the target region and the AWS account number.